**Q: Can Claude in our Slack channel actually change things in our tools, or is it read-only? If it can make edits, how would we know who requested them?**

Claude Tag is not read-only. Added to a channel in a team workspace like Slack, Claude can answer questions, compile information from multiple sources, flag issues, draft entire documents, and make updates and changes right in your team's tools. It does this work from its own accounts, and it logs every change along with who asked for it, so each edit can be traced to the teammate who requested it. Claude Tag is available for Team and Enterprise accounts, and your organization controls how much access Claude has to sensitive data and tools.